**Q: When `connection_status` comes back null, my code marks the customer as unlinked and shows them a "reconnect" banner. Reasonable?**

No, `null` shouldn't be read as unlinked. When your back end checks a Linked billing customer with `GET /v1/user_profiles/{id}`, treat a `connection_status` of `null` as unknown. The same rule covers a status whose `type` your code doesn't recognize: it's unknown, neither linked nor unlinked.

Give your data model a separate unknown state and send both cases there, including the default branch of any switch on `type`. The reconnect banner then appears only for a status that your code recognizes as ended. A connection is the record tying the customer's Claude organization to their user profile. Linked billing is part of Claude Platform OAuth, a Beta Service whose endpoints, parameters and behavior can change.